**Q: How many general error codes does the Zoom Windows Meeting SDK have, and what do the first few mean?**

The global codes carry the prefix `SDKERR_`. The partner-built Zoom plugin for Claude, in its Windows guide for SDK v6.7.2.26830, lists them from 0, `SDKERR_SUCCESS`, to 31, `SDKERR_NOT_IN_MEETING`. Error codes differ between SDK versions, so that range applies to this release.

| Code | Name | Meaning |
|---|---|---|
| 1 | `SDKERR_NO_IMPL` | The feature is currently not available |
| 2 | `SDKERR_WRONG_USEAGE` | Incorrect usage of the feature |
| 3 | `SDKERR_INVALID_PARAMETER` | Wrong parameter |
| 4 | `SDKERR_MODULE_LOAD_FAILED` | Loading a module failed |
| 5 | `SDKERR_MEMORY_FAILED` | No memory allocated |
| 6 | `SDKERR_SERVICE_FAILED` | Internal service error |

When you search for code 2, use the spelling `USEAGE`, as the guide writes it.